**Is there ready-made markup for starting approval?**

Yes. HTML, colors and a logo can be copied straight into your product for the control that customers click to start Linked billing approval. Linked billing, in beta on Claude Platform, bills Claude API requests to a customer's Claude organization after they approve your app. The control fits on the screen where customers handle billing or integrations. It is the "Link your Claude organization" button.